Questions that are answered in a company's policy or in Light help articles can be put to Claude by a user who has connected Claude to Light, the finance platform for company spend, bills, cards and accounting. The link is the Light connector in the Claude marketplace. For tools, its listing shows `read_help_article`, `get_help_articles` and `query_policy`, among others.